The maintainer of a public library's reference-desk assistant keeps a small lookup table that maps each kind of declined question to the model that should try next. Keeping it current is a chore, and she would rather not choose the models at all.

With Claude Opus 5.6, server-side fallback (beta) can make the choice. On a supported platform, she sends the `server-side-fallback-2026-07-01` beta header and sets the Messages API field `fallbacks` (`Fallbacks` in C# and Go) to `"default"`. The refusal's category, the label that Claude Opus 5.6 reports in `stop_details.category` when its safety classifiers decline a request, then determines which model handles the retry.

A retry is not guaranteed. If a category has no default model, the refusal stands, so the assistant still needs a path for responses with `stop_reason: "refusal"`.